Suppose a session exists in Claude Managed Agents (beta), your C# code has already opened its event stream, and you want the agent to write a prime-number script. The request travels as an event. Wrap the text in a `BetaManagedAgentsTextBlock`, place that block in `Content`, and send the whole thing as a `BetaManagedAgentsUserMessageEventParams`. Don't reverse the order: the stream has to be connected before the message goes out.

```csharp
var events = client.Beta.Sessions.Events;
Task Send(BetaManagedAgentsEventParams e) => events.Send(session.ID, new() { Events = [e] });

using var stream = await events.WithRawResponse.StreamStreaming(session.ID);
await Send(new BetaManagedAgentsUserMessageEventParams
{
    Content = [new BetaManagedAgentsTextBlock { Text = "Write a script that prints the first 20 primes" }],
});
```